`requestedSchema` is the object schema inside a form-mode `elicitation/create` request, which a Model Context Protocol (MCP) server on version 2026-07-28 uses to ask the user for structured data. Its properties can include booleans, with or without a `default`, and strings restricted by an `enum`. A property can carry a `description`, and the `required` array names the mandatory fields.

```json
"requestedSchema": {
  "type": "object",
  "properties": {
    "confirmBooking": {
      "type": "boolean",
      "description": "Confirm the booking (Flights + Hotel = $3,000)"
    },
    "seatPreference": {
      "type": "string",
      "enum": ["window", "aisle", "no preference"],
      "description": "Preferred seat type for flights"
    },
    "travelInsurance": {
      "type": "boolean",
      "default": false,
      "description": "Add travel insurance ($150)"
    }
  },
  "required": ["confirmBooking"]
}
```